**Q: When I build the JWT for a Zoom Video SDK session, `role_type` 0 makes me the host, correct?**

No, it is the other way around: `role_type` is 0 for a participant and 1 for a host. The Linux troubleshooting guide in the Zoom plugin, a partner-built Claude plugin in anthropics/knowledge-work-plugins, generates a host token in Python like this:

```python
import jwt
import time

payload = {
    "app_key": SDK_KEY,
    "iat": int(time.time()) - 30,
    "exp": int(time.time()) + 7200,
    "tpc": "exact-session-name",  # MUST match sessionName
    "role_type": 1  # 0=participant, 1=host
}
token = jwt.encode(payload, SDK_SECRET, algorithm="HS256")
```

Here `app_key` holds the SDK key, `iat` is the current time minus 30 seconds, and `exp` is the current time plus 7200 seconds. The token is signed with the SDK secret using HS256. The `tpc` claim must exactly match the `sessionName` that the app joins.